**A key that locks other keys**

"Would my cloud key have to encrypt every saved lesson itself?" The question comes from a developer of a language tutoring app on Claude Platform, who wants the app's stored data at Anthropic to depend on a key held in her own cloud account.

Customer-managed encryption keys (CMEK) fit this goal, and her key does a narrower job than she pictured. Anthropic encrypts stored data with data keys. Her key encrypts those data keys, an operation called wrapping. The two-layer design is known as envelope encryption.

Whenever Anthropic needs to write or read stored data, it asks her key management service (KMS) to wrap or unwrap a data key. The data key then encrypts or decrypts the data. Her own key operates on data keys only.